**Q: I'm writing a TRES `assetBalance` query filtered by a list of ids, so I declared the variable as `[ID]`. That's correct, isn't it? Also, how are chains named?**

The type is wrong. The schema notes in the `tres-recon-gaps` skill (TRES Finance plugin for Claude Code) state that `id_In` takes `[String]`, not `[ID]`:

```graphql
query GetAssetBalancesWithFiat($ids: [String], $limit: Int, $currency: String) {
  assetBalance(id_In: $ids, limit: $limit, currency: $currency, excludeUnderDelegation: true) {
    totalCount
  }
}
```

Chains are values of the Platform enum. The skill lists `ETHEREUM`, `BASE`, `ARBITRUM`, `OPTIMISM`, `POLYGON`, `AVAX`, `AVALANCHE_P_CHAIN` and `MANTRA`, and it marks that list as incomplete, so other values exist.